**Q: After our preserved-thinking fixes, dropped blocks fell sharply and the eval score held. Done?**

Fewer isn't the target; none is. In the three-arm protocol for Claude API models with preserved thinking (Claude Fable 5.1, for example), Arm 3 is the fixed harness run with `drop_block` set. It has two goals: no `prefix_binding_mismatch` entries on the test slice, and an eval score within noise of Arm 1, the existing score of the unfixed harness. A `prefix_binding_mismatch` entry means a replayed `thinking` block no longer matched the conversation before it. Model-check entries are counted separately.

You've met the score goal, but any remaining mismatch entries mean the first is still open. Also confirm that the slice replays thinking on most turns, since a zero on any other slice is a broken measurement.